"Apply for Enterprise Frontier Safeguards" is the route for a company that no vendor has asked to apply. The alternative is a vendor's link. It fits a company that uses Claude inside a software vendor's product, such as a coding assistant or customer support tool, and was asked by that vendor to apply for zero data retention or Enterprise Frontier Safeguards (EFS, in beta). The link opens the Verification Portal, Anthropic's site for applying to programs, which refers to the vendor as a platform or partner.